**`CLAUDE_CODE_STOP_HOOK_BLOCK_CAP` in Claude Code**

Setting `CLAUDE_CODE_STOP_HOOK_BLOCK_CAP` raises the limit that Claude Code places on consecutive stop-hook continuations. Stop hooks run when Claude finishes responding and can block it from stopping. The standard cap is 8: once stop hooks have continued the turn eight times in a row, Claude Code overrides the next block and ends the turn. Only consecutive continuations count, since the tally resets each time Claude calls a tool.